In "Building effective AI agents," Anthropic uses the phrase "North Star" for the priorities that must guide an agent deployment. The guide names three of them: modular designs, comprehensive observability, and clear success metrics that connect directly to business outcomes. It says they apply whether an organization deploys a single customer service agent or orchestrates multi-agent research systems.